**Q: I assume that when Impel's support reps got Claude triage agents, all the saved time just went into closing more tickets. Is that right?**

Not entirely. Anthropic's customer story on Impel, a vertical AI company serving automotive dealers and OEMs, does report that support reps handle 20% more cases with Claude-based triage agents, which read open cases against account history and draft resolution notes. The time those agents reclaimed, however, goes to platform migrations and to what Britt DeJohn, Impel's SVP of Operations, calls "plenty of side quests." The story also describes the reclaimed time as going to migrations and strategic projects. Before this, each quarter at Impel brought strategic projects that nobody was free to run.